**Q: If I just ask Claude for my ETH balance, that kicks off the TRES recon gaps skill, right? It deals with balances after all.**

No. The tres-recon-gaps skill in the TRES Finance plugin for Claude Code is meant to trigger only when you explicitly ask to view or close reconciliation gaps, the mismatches between ledger and on-chain balances. Its description says not to trigger for general balance queries, transaction history or ledger browsing, and a plain request for an ETH balance is a general balance query.

Requests that are supposed to trigger it mention the gaps themselves. The skill's own examples include "show me the reconciliation gaps", "close the recon gaps", "view gaps for today", "plug the reconciliation gaps for ETH" and "fix the gaps for USDC and BTC".